A ski resort's guest app has a `get_lift_status` tool, and the developer wants Claude to write one script that checks every lift instead of asking about each in turn. On the Claude API, this is programmatic tool calling, in which Claude's code calls a custom tool from inside a code execution container. It needs two entries in the request's `tools` array: the code execution tool, and an `allowed_callers` field on the custom tool's definition. In the Python SDK, the list passed to `client.messages.create` looks like this:

```python
tools=[
    {"type": "code_execution_20260120", "name": "code_execution"},
    {
        "name": "get_lift_status",
        "description": "Return the status of one lift as a JSON object.",
        "input_schema": {
            "type": "object",
            "properties": {"lift": {"type": "string"}},
            "required": ["lift"],
        },
        "allowed_callers": ["code_execution_20260120"],
    },
]
```

The code execution tool version must be `code_execution_20260120` or later. The model must also support the feature, as `claude-opus-5-6` does; Claude Haiku 4.5 does not.